# How to Keep Common Room Queries Inside a User's Territory

These steps follow the `Me` context guide in the partner-built Common Room plugin, which is part of Anthropic's knowledge-work-plugins repository. They describe what the guide tells Claude to do when a request should be limited to the user's own territory. `Me` is the Common Room object for the currently authenticated user.

**Step 1: Fetch `Me` first.** The guide's instruction is to always fetch the object before account research, before prospecting, and before any other workflow that should be scoped to the user's territory.

**Step 2: Read the segment list.** Along with profile data, `Me` returns all of the segments belonging to the user, giving a name and a segment ID for each one. These correspond to the "My Segments" tab in the Common Room product.

**Step 3: Filter to those segments by default.** For account research, prospecting and briefings, results are limited to the user's own segments. The request "Show me accounts showing buying signals" is therefore scoped to My Segments.

**Step 4: Remove the filter when the user asks for a broader view.** The request "Show me all accounts in the workspace showing buying signals" is the guide's example of an override, and the segment scope is dropped for it.

**Step 5: Flag accounts that fall outside the segments.** When the user asks about an account that is not in any of their segments, the guide gives Claude this note to use: "This account doesn't appear to be in your segments — would you still like me to research it?"